**I set `betas` to an empty list in C#, and streamed refusals stopped falling back. Related?**

Yes. By default, the client-side refusal fallback middleware (beta) sends `fallback-credit-2026-07-01`. An empty `betas` list sends none, and refusals then have no credit token. For streaming, the Claude SDKs decide by token and timing:

| Streamed refusal | Python, Go, PHP | TypeScript, C#, Java, Ruby |
| --- | --- | --- |
| Has a credit token | Retried | Retried |
| No token, before any output | Retried | Returned to you |
| No token, partway through | Returned to you | Returned to you |

So `BetaRefusalFallbackHandler` in C# retries a streamed refusal only when it carries a token. Restore the default beta so that refusals can carry one. Non-streaming requests differ: every refusal is retried, with or without a token.